Amara manages the budget for a small automation team. She prints Claude's whole raw reply after each spreadsheet request and scrolls through it, hunting for what Claude said, which tools it called and how many tokens were spent.

A short Python loop from the Claude Cookbook tutorial "Introduction to Claude Skills" (October 14, 2025) separates these parts for a beta Claude Skills request, such as one using the `xlsx` skill through `client.beta.messages.create`:

```python
for content in response.content:
    if content.type == "text":
        print(content.text)
    elif content.type == "tool_use":
        print(f"Tool: {content.name}")
        if hasattr(content, "input"):
            print(f"Input preview: {str(content.input)[:200]}...")

print(f"Input: {response.usage.input_tokens}")
print(f"Output: {response.usage.output_tokens}")
```

Blocks of type `"text"` carry the written reply in `content.text`. For `"tool_use"` blocks, the loop shows the tool's name and the first 200 characters of its input. Amara's token counts come from the two `response.usage` fields.